Bram, an office IT administrator, is tidying a cluttered Linear workspace. He wants to remove junk tasks, set aside old ones he may need again, fix some tags and stop notifying a teammate who changed roles.

The linear-api skill's reference in Anthropic's claude-tag-plugins repository lists a Linear GraphQL mutation for each job. `issueDelete(id)` is a soft delete that moves the issue to trash, which fits the junk. For older work, `issueArchive(id)` archives an issue and `issueUnarchive(id)` restores it.

Tags are labels in Linear: `issueAddLabel(id, labelId)` and `issueRemoveLabel(id, labelId)` toggle one label at a time. Subscriptions are managed with `issueSubscribe(id, userId)` and `issueUnsubscribe(id, userId)`, so Bram calls the second with his teammate's user ID on each issue concerned.